Confirming that a model balances and that its cash agrees everywhere takes three subtractions, all required to come out at 0. Assets minus Liabilities minus Equity is the BS Balance Check. Balance sheet Cash minus the cash flow statement's Ending Cash is the Cash Tie-Out. Monthly Closing Cash minus annual Closing Cash is labeled Cash Monthly vs Annual. All three are listed among the check formulas in `references/formulas.md` of the 3-statement-model skill, in Anthropic's anthropics/financial-services repository.